The Go compiler rejected a line in a mock-interview trainer: the developer had tried to append Claude's reply straight onto the slice of earlier turns, and the types did not match.

In the Anthropic Go SDK the history is a `[]anthropic.MessageParam`, and a response from the Claude API has to be converted before it fits there. `message.ToParam()` performs that conversion. The order is to append the converted reply, append the next user message, and send the whole slice again:

```go
messages = append(messages, message.ToParam())
messages = append(messages, anthropic.NewUserMessage(
	anthropic.NewTextBlock("I led a team of four on that project."),
))

message, err = client.Messages.New(context.TODO(), anthropic.MessageNewParams{
	Model:     anthropic.ModelClaudeOpus5_6,
	Messages:  messages,
	MaxTokens: 1024,
})
```

If the trainer later gains tools, the first line stays the same. A tool-calling loop also appends `message.ToParam()` before adding the user message that carries the tool results.